`code_execution_domain_allowlist_template` (admin setting "Domain allowlist") shows which domains code execution can reach in chats and Cowork. The Compliance API returns it from `GET /v1/compliance/organizations/{organization_id}/settings`. `custom` allows the domains in `code_execution_domain_allowlist`, the list that admins add under "Additional allowed domains". `package_managers` allows those domains and package managers. `full_egress` allows all domains. While network access is off, the template is null and the list is empty:

```json
[
  {"type": "string", "name": "code_execution_domain_allowlist_template", "value": null},
  {"type": "string_list", "name": "code_execution_domain_allowlist", "value": []}
]
```